**My Zoom RTMS dashboard calls `fetch('/api/sessions')`. I assumed that's fine even once it sits behind nginx at `/my-app/`, since it's just a path. Right?**

No. For a Zoom Realtime Media Streams (RTMS) app deployed behind a reverse proxy with a path prefix, the RTMS quickstart in the Zoom plugin of Anthropic's knowledge-work-plugins repository says API calls must use relative paths, and it names `fetch('/api/sessions')` as the form to avoid. Its version derives a base from the page's own location:

```javascript
const basePath = window.location.pathname.replace(/\/$/, '');
fetch(`${basePath}/api/sessions`);  // NOT fetch('/api/sessions')
```

The `replace(/\/$/, '')` call strips a trailing slash from the pathname, and `/api/sessions` is appended to the result. On a page served at `/my-app/`, `basePath` becomes `/my-app` and the request goes to `/my-app/api/sessions`.